`webhook-id` and `request_id` are two locations for one identifier. When Anthropic calls an AI security server through Inference hooks, a feature restricted to Claude Enterprise organizations, `webhook-id` arrives as an HTTP header and `request_id` arrives as a field in the body. Their values are equal, and the value is unique for each delivery. Server code can read it from the header or from the parsed body.